The personal account option of Claude's Microsoft 365 connector accepts personal Microsoft accounts such as Outlook.com, Hotmail, Live, or MSN. It connects two services, Outlook and OneDrive, and no administrator has to set it up. The option exists on the Free, Pro, Max, and Ultra plans. Team and Enterprise plans don't offer it, because they support work or school accounts only.